A Java developer might override a field for one fallback model, stream the Claude request, and find that the override had no effect. The same happens in the Ruby, C# and TypeScript SDKs. Moving the value onto the request solves it, and so does disabling streaming for that request. The cause is a streaming rule of the beta client-side fallback middleware in those SDKs: from a fallback entry, only `model` and `speed` are applied.